**Runbook: Claude responses end with `stop_reason: "max_tokens"` while thinking is on**

*What the signal means.* The response reached the cap in `max_tokens` and stopped there. On the Claude API that cap covers a request's total output, so thinking and response text draw on one allowance.

*First action.* Raise `max_tokens` until it leaves room for both the thinking and the answer.

*What not to count on.* The `effort` parameter guides thinking depth without guaranteeing a token count, so it cannot assure that output fits under a small cap. Only `max_tokens` acts as a hard ceiling on thinking costs.

*If the real problem is that Claude thinks too often.* A large or complex system prompt can have this effect. One option is to tell Claude when thinking is worthwhile:

```text
Thinking adds latency and should only be used when it will meaningfully improve
answer quality - typically for problems that require multistep reasoning. When in
doubt, respond directly.
```

Effort can be the better control, depending on the model:

| Model | Action |
| --- | --- |
| Claude Fable 5.2 | Lower the effort level and skip the prompt above. In Anthropic's testing, telling this model to answer directly without deliberating didn't stop it from thinking at `medium` effort and above. |
| Claude Sonnet 5.6 | Begin with `low` effort. For a further reduction, add the prompt that was tested on that model. |

*If someone proposes turning thinking off.* Confirm that it is possible before writing the change. Whether a Claude model allows thinking to be disabled, and at which effort levels, differs from model to model, so the answer has to be looked up for the exact model that the service calls.